**Q: Anthropic Terraform provider on Bedrock: `Cannot tell whether the resource exists`. Why? Has my resource been dropped from state?**

A: The resource is still in Terraform state. With `platform = "bedrock"`, a run that reads or deletes a resource stops with `Cannot tell whether the resource exists` in two situations. One is that your AWS account doesn't have Claude Managed Agents in the region given by `aws_region`. The other is that the Amazon Bedrock project, whose ID is given by `workspace_id`, doesn't exist. In both cases the provider keeps the resource in state, so those two arguments are the ones to look at.